**`statsPeriod` and `start`/`end` in Sentry**

`statsPeriod` is the Sentry REST API's relative time filter, with values such as `1h`, `24h`, `14d` and `90d`. The alternative is the pair `start` and `end`, given in ISO-8601. The two forms are mutually exclusive, so a request uses one or the other. Most endpoints default to 14 days. The sentry-api skill in Anthropic's claude-tag-plugins repository adds that `start`/`end` unlocks ranges longer than the cap on `statsPeriod`.

```
GET /api/0/organizations/{org}/events/?field=title&statsPeriod=90d
```